# Design note: what happens to dictated words when a recording ends by itself

Claude Code offers voice dictation in the terminal and in its VS Code extension, both with a claude.ai account. When a recording stops without the user ending it, both surfaces keep the recognized words in the prompt and leave them unsent.

**In the terminal.** A footer reading `text kept · enter to send` or `dictation stopped` means that the words in the prompt haven't gone to Claude. `Enter` sends them. In tap mode, where one keypress starts recording and another sends, an unedited transcript can be extended by resuming the recording. Before v2.1.332 the behavior differed: tap-mode recordings stopped after 15 seconds with no recognized words or after two minutes, and Claude Code then sent any transcript of three or more words.

**In the VS Code extension.** Three messages announce that the extension ended the recording:

- `Dictation stopped: no speech recognized for 60 seconds`
- `Dictation stopped at its 10-minute limit`
- `Dictation stopped: this panel was hidden`

What was already recognized remains in the prompt box, and clicking the microphone button again adds to it.

**Limits in VS Code depend on panel visibility.**

| Panel state | Ends after no recognized words for | Ends at the latest |
| :- | :- | :- |
| Visible, with working connection and microphone | 60 seconds | 10 minutes after the recording starts |
| Hidden | 15 seconds | Two minutes after the panel was hidden |

Since hiding the panel shortens both limits, it should stay visible during dictation.